**Turning tool data into text for the model**

Output schemas define the structured data of a Model Context Protocol (MCP) tool, and the example weather server also prepares a text version for the model. In the TypeScript MCP SDK code (2.0.0 or higher), a forecast period becomes newline-separated lines with labels such as `Temperature:` and `Wind:`. `Forecast` below is the type derived from the `get_forecast` output schema.

```typescript
function formatPeriod(period: Forecast["periods"][number]): string {
  return [
    `${period.name}:`,
    `Temperature: ${period.temperature}°${period.temperature_unit}`,
    `Wind: ${period.wind_speed} ${period.wind_direction}`,
    `Forecast: ${period.detailed_forecast}`,
  ].join("\n");
}
```

Alerts get the same treatment, starting with an `Event:` line, from the companion helper `formatAlert`.